**`keepAlive` expiration and sensitive task data (MCP SEP-1686)**

`keepAlive` is the time in milliseconds that a task's results stay available after completion in SEP-1686 (Tasks), a Model Context Protocol proposal created 2025-10-20. It is not meant to be the only cleanup mechanism for tasks that contain sensitive data. Requestors, the parties that start tasks, SHOULD delete such tasks promptly with `tasks/delete` instead of relying solely on `keepAlive` running out. Receivers may still reject a delete request or not support deletion. The SEP is a historical record of the experimental tasks feature in the `2025-11-25` specification.